Sensitive actions are a category of Admin API operation with a stricter credential rule in Claude Console organizations. The Admin API manages a Claude Platform organization programmatically, and inviting a member is one example of a sensitive action. By default, these actions accept only an access token with the `org:admin` scope, sent in the `authorization: Bearer` header. A Console Admin API key, which starts with `sk-ant-admin...`, is not sufficient for them under that default.